Generation is the last of the four stages in which a Claude model, such as "claude-haiku-4-5", processes a request to the Anthropic API. The contextualized embeddings, which are lists of numbers representing word meanings refined by surrounding words, pass through an output layer that calculates probabilities for each possible next word. After selecting a word, Claude adds it to the sequence and repeats the entire process for the following word.